A developer of a recipe planning app for restaurant chains has so far used only standard Claude API requests. A chain asks to pay for its own usage. The developer learns that this takes an extra dated value on the request, and asks a teammate what such a value is for.

It is a beta header. Beta headers on the Claude API give access to experimental features and new model capabilities before they become part of the standard API. Sending one is how a request gets to use such a feature early.

The feature that the chain wants is Linked billing, which lets customers pay for an app's Claude usage through their own Claude organization. It is in beta, and its header is `user-profiles-billing-2026-10-01`. The recipe app needs that header only on requests that send the `billing_policy` field.